**Seeing which packages an environment lists**

`pandas` and `numpy` are the packages of the sample environment `python-data-analysis`, shown in the example reply of the Claude API's beta List Environments method (`GET /v1/environments`). They are grouped by package manager:

```json
"pip": ["pandas", "numpy"]
```

Next to `pip` are arrays for `apt`, `cargo`, `gem`, `go` and `npm`, all empty in the sample, plus a `type` field with the value `"packages"`. The object holding these six arrays is `packages`, found inside the environment's `config`.